Searching ThoughtSpot's general developer documentation has its own guidance within the ThoughtSpot Spottercode plugin from the Claude marketplace. Two other parts of the plugin are dedicated to specific topics, namely the REST API v2 and the Visual Embed SDK. The part that gives guidance for the general documentation search is named `get-developer-docs-reference`.